**My coding agent keeps stopping with `stop_reason: max_tokens`. I set a small cap to save money. What value should I use?**

Raise `max_tokens`, the output cap on a Claude API request, to 64,000. A `stop_reason` of `max_tokens` means the attempt ran into that cap.

Two findings from Anthropic's tests support the number. Across roughly 18,000 turns, just 7 went longer than 64,000 tokens, so the higher cap leaves room for nearly every turn. The worry about paying more also did not hold up: cost per solved task did not increase. These are Anthropic-internal, directional measurements, so confirm on your own workload by tracking cost per solved task before and after the change.